**Finding out that a customer disconnected an app**

An engineer looking for a webhook event to subscribe to for customer unlinks won't find one, and Anthropic doesn't email the developer about them either. The email about a customer's unlink goes to that customer's own Admin and Billing members. Keeping the product's view accurate means choosing a checking frequency and having the app verify that each customer remains linked. This constraint applies to Linked billing (beta), through which customers' Claude organizations pay for an app's Claude API usage.